**What to key on when tracking Security posture controls**

*My dashboard matches Compliance API Security posture controls on the label "Single sign-on (SSO)" and checks for "On". Safe enough?*

That approach is fragile. `display_name`, `current_value` and `desired_state` are English display text, and their wording can change. Match on `id` instead: identifiers like `sso_enabled` and `directory_sync_enabled` never change and are identical for every organization.

Both value fields can also be empty. `current_value` is `null` on a manual control or when no value was read. `desired_state`, the recommended value, is `null` when there is none for that organization. Use those strings for showing to people. For comparisons in code, take the control's `setting_name` and look it up in the same organization's effective settings.